**Q: If I interrupt a Claude Managed Agents session and a workflow run finishes later anyway, is its outcome lost?**

No. In Claude Managed Agents (beta), a dynamic workflow run that ends after a `user.interrupt` still emits `workflow_run.status_ended`. What you might not get is the agent's reaction. Normally the agent takes a turn on the notice that a run ended, but after an interrupt that turn might never come.

You have two ways forward. Read the run's `result` yourself if you only need to know how it ended. Or send a `user.message` if you want the agent to respond. That message returns 400 while the session is `idle` with `budget_reached`, or with `requires_action` (where async tools usually get it accepted), so clear those first.